# Help desk reply: "Can you reset our channel by removing it from Claude Tag?"

Thanks for the ticket about Claude Tag, the Slack teammate that answers when you mention Claude in a channel. You want new instructions in your channel and suggested removing it to start clean. I advise against that.

**Removal destroys data.** When a channel is removed from Claude Tag, its sessions and its memory are deleted, and nobody can reverse the removal. It is the wrong tool for changing wording.

**A settings change is enough.** The Claude Tag API, a beta for Claude Enterprise organizations, can change how Claude behaves in a single channel or across a workspace. Your request concerns one channel, so I will change it at that level. A setup request for a channel that is already set up replaces the settings it sends and keeps the rest. Claude Tag has channel and workspace rules for setup, removal and Enterprise Grid, and I will check them before touching anything.

**The old key still works.** You asked whether we can still make changes now that the colleague who created our Enterprise Admin API key has left. We can. The organization owns that key, and its creator's departure did not disable it. I can't send it to you, since it shouldn't be shared.

**One caveat if you forward this.** An organization under a restricted compliance configuration, zero data retention being one example, may send the Claude Tag API nothing but `GET` and `DELETE` requests. A team in that position should check which of these operations are open to it.